# Choosing model and effort controls in Claude Code

Claude Code 2.1.257 (September 1, 2026) added several controls for which model runs and at what effort level. Match the need to the control.

**You want the newest Fable model.** The release introduced Claude Fable 5.1, ID `claude-fable-5-1`, as the default Fable model. It has 1M context and was listed at $10/$50 per Mtok (million tokens); a cache read on Fable 5.1 was listed at $0.25/Mtok. If you work through a Claude apps gateway, the aliases `fable` and `best` stayed on Fable 5 for the time being, since gateways without Fable 5.1 configuration reject the new model. Pick it by name in `/model`.

**You want every subagent on one model.** Use `CLAUDE_CODE_SUBAGENT_MODEL_FORCE`. It applies `CLAUDE_CODE_SUBAGENT_MODEL`, or the main model, to all subagents and disregards both per-spawn choices and models named in agent definitions. Leave it out if those overrides should stand.

**You want a different effort for this session only.** Press `s` in `/effort`, the same key that `/model` uses for the purpose.

**A new model is held at its default effort.** The `--effort` flag was changed to lift that hold for one session, where it had lifted it permanently before. For a Remote Control session, an effort chosen on claude.ai began to apply while the hold is in place.

**You work in VS Code.** The extension gained a model pill in the input footer. It shows the current model and opens the picker, which has an Effort row and a "More models" page.